**Will an upgrade keep its reasoning on another cloud?**

A developer has seen Claude Fable 5.1 read Claude Fable 5 `thinking` blocks on the Claude API and wonders about Microsoft Foundry or Amazon Bedrock. The platform does not change the answer, with two conditions: the platform has to offer both models, and the account rules of preserved thinking still hold. What decides readability is the pair of models, tested by the model check, so model switches behave alike on every platform.